`transcribe-video` is the skill in the VideoDB plugin for Claude that transcribes a video or audio file to text. The plugin's marketplace listing says to use it when the user wants the transcript of a YouTube video, podcast, interview, lecture, meeting or call recording, voice note or their own file. Despite the name, it accepts audio as well as video.